**Two requests, two prices**

Consider an 80,000-token prompt and a 150,000-token prompt sent to the same Claude model. The shorter one is priced at $0.10 per million input tokens and $0.50 per million output tokens. The longer one crosses the 100,000-token threshold, so its rates are $0.50 for input and $2.50 for output per million tokens. Prompt length determines the output rate as well as the input rate. This tiered scheme is how Claude Haiku 5.5 (`claude-haiku-5-5`) is priced.